**Q: An agent is misbehaving in one of my OpenShell sandboxes. I'm new to the openshell-policy reference in claude-quickstarts. Is there a panic button?**

Yes, `agentpolicy stop` is the kill switch. Its scope can be one session, every session of an agent, of an environment or of a profile (one kind of agent), or everything on this sandbox host:

```sh
agentpolicy stop --session sesn_... --reason "what happened"     # or --agent, --environment, --profile, --all
agentpolicy status
agentpolicy resume --session sesn_...
```

Use `agentpolicy status` to list the stops in force and the ledger file they are recorded in. When you want to let the session run again, `agentpolicy resume` lifts the stop that has that scope.